**Starting a Claude Managed Agents session on a specific agent version (Go)**

*My older code pins the agent version with `OfBetaManagedAgentsAgents`, plural. A teammate writes it singular. Which of us has the typo?*

Neither of you, because the name depends on the SDK release. Anthropic Go SDK 2.16.0 and earlier call the field `OfBetaManagedAgentsAgents`. Later releases call it `OfBetaManagedAgentsAgent`, so check the version in your project and use the matching spelling.

The field is the typed variant of `anthropic.BetaSessionNewParamsAgentUnion`, the type of `Agent` in the parameters for `client.Beta.Sessions.New`. Claude Managed Agents agents are versioned, and this variant is the one to use when a session needs a particular version. It takes `&anthropic.BetaManagedAgentsAgentParams`, with an `ID` and a `Version` set through `anthropic.Int`. The other option, `OfString`, carries just the agent ID.